Flooding closed a golf course for nine days, and the developer of its tee-time app suspended the agent that writes the daily course-conditions note. On reopening morning at 8:00, the 6:00 note is absent, and members are arriving.

That is how unpausing works for a scheduled deployment in Claude Managed Agents (beta), the cron job that starts an agent session at each firing. `client.beta.deployments.unpause(id)` clears the deployment's `paused_reason` and resumes from the next scheduled occurrence. Triggers missed during the pause are not backfilled, so neither today's 6:00 slot nor the earlier ones will run. The next automatic note comes tomorrow.

For a note this morning, add a manual run, which creates a session immediately:

```python
client.beta.deployments.unpause(deployment.id)
client.beta.deployments.run(deployment.id)
```

The Python SDK sends the required `managed-agents-2026-04-01` beta header on both calls.